Suppose a banker has a target company and a strategic situation such as "exploring strategic alternatives", and wants comparable companies (comps) and precedent transactions (precedents) gathered from market data. Claude's marketplace listing for the Pitch Agent plugin describes a component that pulls both autonomously once it has the company and the situation. This end-to-end investment banking pitch agent is named `pitch-agent`, like the plugin that contains it.